Why would a Claude Managed Agents session announce a tool call and then not run it? The call is probably paused, waiting for the client application to allow or deny it, and the session holds until a tool confirmation event arrives. A Java client sends one through the beta method `client.beta().sessions().events().send(...)`. Two permission situations produce such a pause: a tool whose policy is `always_ask`, and a tool whose policy is `auto` when no determination was reached for the call.